UTF-8 with a byte order mark is the encoding to expect in the CSV files downloaded from the **Analytics** page in the Claude for Government tenant admin portal, a page that is in beta. This matters when a script, instead of a person, reads exports such as **Totals** or **By organization**. Set the script to expect UTF-8 text that includes the byte order mark.